Running work in parallel, chaining operations together and routing conditionally are architecture patterns for autonomous AI systems, and effective debugging strategies are taught along with them. Developers who want to design agent-based workflows with Claude models on Google Cloud can study all four topics in Claude Academy's "Claude on Google Cloud" course. The section to open is "Agents and workflows".